`claude_tag_metrics.active_day_count`, which tracks days a user was active in Claude Tag in Slack, follows specific null rules in List User Activity (`GET /v1/organizations/analytics/users`, Claude Enterprise, `read:analytics` scope). It is null when Claude Tag data cannot be read for the request. Otherwise, a row filtered by project shows 0, and any other row shows null when no covered day was measured.